Ines builds a logbook app for scuba divers and wants a rule of thumb for which identity Terraform uses on her laptop, where she has a login that she set as her current profile months ago.

For the Anthropic Terraform provider, the active profile is the last resort. It applies only when five earlier places turn up nothing: the provider block's `profile`, `api_key` or `auth_token`; `ANTHROPIC_API_KEY`; `ANTHROPIC_AUTH_TOKEN`; the profile named by `ANTHROPIC_PROFILE`; and the federation environment variables. Any one of these, left over in a shell, displaces it.

The provider block sits at the top of the order, so naming the profile there settles the question whatever the shell holds:

```hcl
provider "anthropic" {
  organization_id = "00000000-0000-0000-0000-000000000000"
  profile         = "divelog"
}
```

`organization_id` appears because every provider block on the Claude API requires it.